**Lab: find a project's scheduled task runs among its remote sessions**

**Goal.** Use the Compliance API to list remote sessions for a project in the new projects experience, including runs of its scheduled tasks. You need a Claude Enterprise organization and a Compliance Access Key with `read:compliance_user_data`.

**Step 1: pick valid IDs.** List projects and choose those whose `is_coordinated` is `true`; `project_ids[]` accepts no others. One request takes 1–10 IDs, and the chosen projects can hold up to 5,000 sessions in total. Note each project's `organization_uuid`.

**Step 2: send the request.**

```bash
curl --fail-with-body -sS -G \
  "https://api.anthropic.com/v1/compliance/apps/sessions/remote" \
  -H "x-api-key: $ANTHROPIC_COMPLIANCE_ACCESS_KEY" \
  -H "anthropic-version: 2026-10-21" \
  --data-urlencode "organization_ids[]=91012d09-e48b-438e-a489-1bebfd8fa6f9" \
  --data-urlencode "project_ids[]=chan_01Hq7ZkXw3Tn5vB8mRc2LdPy"
```

The call has to cover exactly one organization, so a key with access to several names only the project's organization.

**Step 3: break it on purpose.** Each of these edits returns a 400: adding a second `organization_ids[]` value, adding `user_ids[]`, passing an eleventh project ID, or passing a classic project's ID.

**Step 4: look for task runs.** Runs that take place in the project conversation or in a thread are covered by the filter. Runs that have their own session can be returned as well, provided they started on or after November 24, 2026.

**Step 5: compare.** Remove `project_ids[]` and list again. Runs of the project's Claude Code scheduled tasks that have a session of their own are left out of this unfiltered result, which makes the filter the right choice when those runs matter to your export.